**Q: I'm a regular member of our company's Anthropic account. Can I register the OAuth app for signing in with Claude myself, and which account does it belong in?**

You need the Admin role in the organization that will hold the app, so a member without it has to get that role or hand the job to an admin.

The right organization is a Claude Console organization on the first-party Claude API (`api.anthropic.com`). A claude.ai organization isn't where these apps are created. If your company uses Claude only through a cloud platform, create a separate organization on the Claude API for the app. Signing in with Claude is in beta, so its behavior can change.